Halving each line of the Claude Opus 5.5 price list yields the rates of another model on the Claude API. Per million tokens, $20 USD of output becomes $10, $4 of input becomes $2, the $8 1-hour cache write becomes $4, the $5 5-minute cache write becomes $2.50, and the $0.20 cache read becomes $0.10. Cache reads have no universal price, so a cost estimate needs the rate of the specific model in use. The model at the halved rates is Claude Sonnet 5.5.